**Interleaved thinking: scope and effect**

Interleaved thinking in the Claude API affects the position of thinking blocks, the blocks that hold Claude's reasoning, within a tool loop. It isn't a prerequisite for chaining tool calls, which Claude can do whether or not it is in effect. Its scope includes client tools and server tools alike. With server tools, a single response can contain several calls with thinking blocks placed between them.